A request to build an Xsolla shop end to end has a designated starting point in the Xsolla AI Toolkit plugin for Claude. The result of such a build is an Xsolla Headless Shop: a storefront assembled by AI from three parts, namely Login, the Store API and the Headless Checkout SDK. The skill that orchestrates this work and acts as its entry point is shop-setup.